A new hire at a ski resort's app team is asked to replace the token on the private connection to the lift-status MCP server. She can open the connection's details in the Claude Console, but she cannot change anything.

Her role explains it. For MCP tunnels on Claude Platform (research preview), the developer role can view the **MCP tunnels** page and tunnel details only. Creating and archiving tunnels, rotating the tunnel token and managing certificates need the admin role in the organization, so an admin has to do this rotation.

A second permission matters at creation time. The **Set up programmatic access** toggle, which is off by default, appears only for roles that can manage federation rules. Anyone else sees a notice in its place, and the tunnel stack running in the network uses the manual flow. The remaining create steps are the same either way.